**Q: I picked a model with `/model`, so I assumed that model also does the safety reviews in Claude Code's auto mode. Is that right? And why is there a short pause before some actions?**

Not necessarily. In auto mode, a classifier model reviews actions in place of you approving them, and Claude Code's classifier requests can run on a model other than the one you selected with `/model`.

The pause can come from the review itself. Each of Claude Code's own classifier requests sends a portion of the transcript together with the pending action, and that adds one round-trip before the action executes.